**Making a Zoom app show up in Team Chat**

For a Zoom app to be visible in Team Chat, its Team Chat surface has to be switched on. In Zoom Marketplace, that means going to Your App → Features → Surface, ticking **Team Chat**, setting the Home URL and the Domain Allow List, then saving. The Zoom plugin's Team Chat troubleshooting guide, found in anthropics/knowledge-work-plugins, prescribes this for the problem it titles "App not appearing in Team Chat".